More tokens for the very same prompt is a possible result of leaving Claude Opus 4.1, 4.5 or 4.6. Anyone forecasting spend for such a migration has two factors pulling in opposite directions: the price of each token goes down, and the number of tokens that a given text needs can go up. Both effects describe Claude Opus 5.6 (`claude-opus-5-6`) when measured against those three older Opus models.